**Enforcing a clause that needs judgment**

"Alcohol creatives must not depict anyone who appears to be under 25" is a clause from the synthetic policy in the Claude Cookbook content moderation guide, and no schema field answers it. The compiler, which is Claude turning prose into rules, responds by creating a field. It writes a precise yes/no `judge` instruction, sets `type` to ["boolean", "null"], records the clause in `source_policy`, and stores the entry under `derived_fields`. The guide calls this an LLM assertion, and a rule uses it in an ordinary comparison:

```json
{"field": "depicted_person_apparent_under_25", "op": "eq", "value": true}
```